**The starter outline skeleton offer**

`/law-student:cold-start-interview`, the setup skill of Anthropic's claude-for-legal law-student plugin, has a fallback for students who share no outlines. At the end of the materials intake, Claude is told to offer: "Want me to write a starter outline skeleton for your most-avoided subject, in the format you described? You can edit it as you go and it seeds the outline builder for future runs." The offer applies only when no outlines were provided.